**Clearing a subagent's stale tool calls in Managed Agents (Python)**

A subagent's tool call can be closed by the Claude Managed Agents server while the session stream reveals nothing but a change in that thread's status. Watching for result events alone would miss the closure. So the asyncio reference loop for custom tools (beta; Python 3.11+, `anthropic` 2.19.0+) forgets all calls whose `session_thread_id` matches a thread that has terminated, or that went idle for a reason other than `requires_action`. Those signals are `session.thread_status_terminated` and `session.thread_status_idle`.

```python
for call in list(calls.values()):
    if call.session_thread_id == event.session_thread_id:
        del calls[call.id]
```